**A separate S3 skills folder for each Bedrock session**

Each session of a Claude Managed Agents agent on Amazon Bedrock can mount its own S3 skills folder. Write the literal characters `{session_id}` as a folder name, and the service swaps in the session's ID at session creation. The address names a general purpose bucket by name (not an access point alias) followed by at least one folder, and stays within 1024 characters after substitution. In the beta `POST /anthropic/v1/agents` body, that address is the `s3_uri` of an `s3_mount` entry:

```json
{"type": "s3_mount", "s3_uri": "s3://my-bucket/{session_id}/", "region": "us-east-1", "mount_path": "/mnt/skills"}
```